After a run on a fitness tracker's sync service, the developer discovers two problems. The testing helper was never told to leave application code alone, and the reviewing helper was never told what a report should contain or what to say when the code is clean.

Specialists in a Claude Managed Agents (beta) multiagent session get a narrow `system` prompt that fixes both scope and report format. These values go into each specialist's `client.beta.agents.create` call in the Python SDK:

```python
# reviewer
system="Review only the files you are pointed at. Look for concurrency bugs: unsynchronized shared state, lock ordering, non-atomic read-modify-write, retries without idempotency. Report each finding as file:line, the interleaving that triggers it, and a suggested fix; say plainly if you found none."

# test writer
system="Write focused tests for the behavior you are given, run them with the command you are given, and report pass/fail, the relevant output, and the paths of files you added. Do not edit non-test code; if the code under test looks wrong, report that instead."
```

Only a specialist's report returns to the lead agent, so the format decides what the lead can act on. The reviewer stays within its assigned files, and the test writer reports suspect code instead of changing it.